**A colleague told me the initiating-coverage skill bans typed-in numbers everywhere in the workbook. Is that right?**

Not quite. The model-integrity standards for Task 2 (Financial Modeling) of the initiating-coverage skill, in Anthropic's anthropics/financial-services repository, say that projections must contain no hardcoded numbers, but they make an exception for the Assumptions tab. The wording is "No hardcoded numbers in projections (except in Assumptions tab)". Four other requirements sit alongside that one: all formulas link properly across sheets, the model has no circular references, the balance sheet balances for all years, and scenario switching works properly.